**Signed in, but refused**

An executive assistant asks Claude to check her director's upcoming meetings in Claude Desktop on 3P. She is signed in to Microsoft 365, yet the tool comes back with a permission error. She forwards it to Wen, the Entra administrator, who sees a Microsoft Graph `403`.

The company uses the local Microsoft 365 connector, which calls Microsoft Graph directly from the user's device. A permission error or Graph `403` from one of its tools means that a scope (a Graph permission) that the tool needs is unavailable, for one of two reasons. Either the scope isn't consented on the Entra app registration, or an explicit `scope` list in the connector's managed configuration entry excludes it.

Wen adds the scope in both places, on the app registration and in the entry's `scope` list, and then grants admin consent.